# Troubleshooting: a Claude Code plugin doesn't load under organization policy

**Symptom.** A plugin that worked earlier is missing, and `/plugin` shows `Marketplace "<name>" is not in the allowed marketplace list` or `Marketplace "<name>" is blocked by enterprise policy`.

**Cause 1: a list now excludes the marketplace.** The managed `strictKnownMarketplaces` allowlist and `blockedMarketplaces` blocklist aren't only applied ahead of downloads (adding a marketplace, install, update, refresh, auto-update). Claude Code tests installed marketplace plugins against them again each time a session starts.

**Cause 2: the marketplace was never registered.** When any allowlist is set, or a blocklist names a source other than `skills-dir`, a plugin whose marketplace Claude Code can't locate doesn't load, and `/plugin` displays the policy error in place of a not-found error. The usual culprit is a stale `enabledPlugins` entry that points at a marketplace nobody registered. A value of `true` force-enables a plugin, but it doesn't install one whose marketplace is unregistered or disallowed.

**Symptom.** The plugin is hidden altogether.

**Cause.** An administrator may have set its entry to `false` in managed `enabledPlugins`, which blocks the plugin at every scope and hides it. The key can be set in any scope, but managed settings lock it.

**Symptom.** Plugins synced from the user's claude.ai account are absent in terminal sessions.

**Cause.** On Claude Code v2.1.273 or later, `syncClaudeAiPlugins` set to `false` stops terminal sessions from downloading and loading them. Check managed settings and also the user's own user or local settings. That key affects all synced plugins. If only one is missing, look for `"<name>@synced": false` in `enabledPlugins`.